An engineer who has just attached an AWS KMS key to a Claude workspace may open CloudTrail and count four new access-denied errors. That number fits normal behavior on Claude Platform and Claude Enterprise. Attaching made Anthropic check the customer-managed encryption key (CMEK), and each such check writes four errors of this kind to the log. These entries are the expected errors of a CMEK key check.